Tom writes grant applications for a wildlife charity on a Claude Pro plan. Deadline season pushes him over his included usage, and he wants exact figures on prepaying so that he can ask the treasurer for the right sum.

Claude usage bundles are pre-purchased usage credits, sold at a discount in three sizes:

| Bundle | Discount | You pay |
| --- | --- | --- |
| $50 | 10% | $45 |
| $250 | 20% | $200 |
| $1000 | 30% | $700 |

If Tom expects modest overflow, $45 buys the $50 bundle. For a heavier season, $200 buys the $250 bundle, and $700 buys the $1000 one. Bundles are offered on Pro, Max, Ultra and Team plans, and usage credits must be enabled first. Price and plans are subject to change at Anthropic's discretion, and purchases are non-refundable.